**Copy or run setup? Certificates for a rebuilt tunnel directory**

Most ways of returning certificates to a rebuilt Docker Compose `data/` directory, for a Claude Enterprise MCP tunnel with no current backup, are copies. If you bring your own server certificate, copy it on whichever host you are rebuilding. If you bring your own certificate authority (CA), copy it on the first host. Added hosts without your own server certificate take the first host's certificate. When setup originally created the CA, the action on the first host is running setup with a new token.